**Troubleshooting entry: a feature from the Claude API doesn't work on `bedrock-mantle`**

*Symptom.* Code written for the Claude API is pointed at Claude in Amazon Bedrock (the `bedrock-mantle` endpoint). Plain messages succeed, but one capability does not.

*First check: how the input is supplied.* An image or document given as a URL source won't work on this endpoint, and neither will anything that depends on the Files API.

*Second check: which tool the request uses.* Code execution, web search, web fetch and advisor are the server-side tools, and `bedrock-mantle` has none of them. Tool use as a whole is supported, so the Bash, Browser use, Computer use, Memory and Text editor tools are not the cause.

*Third check: which API is being called.* Five API endpoints are unavailable: Message Batches, Models, Admin, Compliance, and Usage and Cost. A batch job or a model-listing call carried over from the Claude API falls into this group.

*Fourth check: the feature's own page.* For anything else, locate the feature through the Features overview and open its Availability section. Look for "Amazon Bedrock", the label that section gives the `bedrock-mantle` endpoint.

*If the feature is supported and calls still fail.* Contact AWS Support or your AWS account team. Give them your AWS account ID, and copy the `request-id` from each failed API response into the case.